**Checklist before reseeding a message thread**

Rebuilding a thread from an old one's fields and conversation calls for two checks in the Claude SDKs (message threads beta, header `message-threads-2026-08-12`). Count the `cache_control` breakpoints, because old messages keep theirs and the limit is 4. Then pass your request options once more, unless you write Ruby, the only SDK that carries them over. Both checks apply to threads started from the helper's params, which are `thread.params`, or `thread.Params` in C# and Go, `thread.params()` in Java and `$thread->params()` in PHP.